**`httpx2.TransportError` counts as a lost refresh, with two exceptions**

`httpx2.TransportError` on the first request marks a refresh as lost in Anthropic's Python sample for Claude Platform Linked billing (OAuth in beta): the refresh might have taken effect. Two errors are caught ahead of it. `httpx2.ConnectError` and `httpx2.ConnectTimeout` mean the refresh token never left the process, so the original tokens are saved back, which removes the hold that blocks a resend, and the error is re-raised.

```python
try:
    response = httpx2.post(TOKEN_URL, json=request, timeout=REQUEST_TIMEOUT)
    lost = is_lost(response)
except (httpx2.ConnectError, httpx2.ConnectTimeout):
    save_tokens(connection_id, tokens)
    raise
except httpx2.TransportError:
    lost = True
```

`is_lost()` checks `5xx` responses.